`spire-agent api fetch jwt` retrieves a JWT-SVID, a SPIFFE workload's signed identity token, straight from SPIRE Agent. Piped through `jq`, it shows the decoded claims, so a developer can compare them with the federation rule before integrating an Anthropic SDK for Workload Identity Federation. SPIFFE implementations other than SPIRE supply the token through their own CLI or Workload API client, and the payload decodes identically.

```bash
spire-agent api fetch jwt \
  -audience https://api.anthropic.com \
  -socketPath /run/spire/sockets/agent.sock \
  -output json \
 | jq -r '.[0].svids[0].svid' \
 | jq -rR 'split(".")[1] | gsub("-";"+") | gsub("_";"/") | @base64d | fromjson'
```